# Comparison: Three Claude Cookbooks Guides That Use RAG

Retrieval-augmented generation (RAG) supplies a model with retrieved material to draw on when it responds. Several guides in the `capabilities` directory of the Claude Cookbooks (GitHub repository anthropics/claude-cookbooks) use it. Three are compared here.

| Guide | Problem it addresses | Role of RAG |
|---|---|---|
| Retrieval Augmented Generation with Claude | Giving Claude domain-specific knowledge | The subject itself |
| Retrieval Augmented Generation with Contextual Embeddings | Chunks that lack sufficient context | The system being improved |
| Classification with Claude | Classification with complex business rules and limited training data | Part of the prompt engineering |

"Retrieval Augmented Generation with Claude" starts from nothing. It builds a RAG system from scratch, optimizes its performance, and creates an evaluation suite. The Capabilities README says readers will learn how techniques like summary indexing and re-ranking "can significantly improve precision, recall, and overall accuracy in question-answering tasks."

"Retrieval Augmented Generation with Contextual Embeddings" concentrates on one weakness. Traditional RAG typically splits documents into smaller chunks so that retrieval is efficient. That approach works well for many applications, yet it can lead to problems when a chunk does not carry enough context on its own. Contextual Embeddings add relevant context to each chunk before it is embedded. The guide teaches how to use them with semantic search, BM25 search, and reranking to improve performance.

"Classification with Claude" treats RAG as one step in a longer workflow. It moves through data preparation, prompt engineering with RAG, testing, and evaluation.